A developer at a car-rental company wrote a small script that flags any diagnostic line not beginning with `OK`. It keeps rejecting the Claude Enterprise MCP tunnel that connects Claude to the fleet database, because some lines begin with `SKIP`. He suspects the HTTP forward proxy is misconfigured.

The script's rule is too strict for the tunnel client's `doctor` command, which shows how the client connects to Anthropic. The forward proxy check passes when each of the two `relay.anthropic.com` hostnames has both of these:

* A `path` line that names the forward proxy
* An `auth` line that starts with `OK`

The `path` lines start with `SKIP` because the `auth` check is the one that tests the connection. His script should look for the forward proxy in each `path` line and require `OK` on each `auth` line.